A Claude Code review finding marked `"CONFIRMED"` or `"PLAUSIBLE"` comes from a review in which a verify pass ran; that value lives in `verdict`, a field missing from inline-only reviews. A finding marked `"fixed"`, `"skipped"` or `"no_change_needed"` has been reported again after fixes were applied, the only time `outcome` is filled in. Both fields belong to findings of the `ReportFindings` tool, which needs Claude Code v2.1.196 or later and is typed in the TypeScript Agent SDK.